**Q: One shared request builder here. If it always adds `thinking.block_binding`, what happens on Claude models that lack preserved thinking, or when thinking is off?**

Those two cases end differently. Assuming the beta header `thinking-binding-controls-2026-08-01` is sent and the thinking type allows the object, a model without preserved thinking treats `block_binding` as a no-op. It still reports model-check drops, which are blocks removed because the current model cannot read them. Turning thinking off is the dangerous case: with thinking type `"disabled"`, sending `block_binding` to the Claude API is a 400 on every model. Have the builder omit the object whenever the type is `"disabled"`.